**Q: I'm not a developer, just someone who knows our process well. My understanding is that I can test my Agent Skills with skill-creator without writing code. Is that right?**

Yes. In March 2026 Anthropic said that, since launching Agent Skills the previous October, it had noticed that most authors are subject matter experts, not engineers. These authors know their workflows but lack the tools to tell whether a skill still works with a new model, whether it triggers when it should, or whether an edit actually improved it. The skill-creator enhancements announced on March 3, 2026 were meant to close that gap by bringing some of the rigor of software development, namely testing, benchmarking and iterative improvement, to skill authoring without requiring anyone to write code.